"Answer directly without deliberating" is the kind of prompt line that Claude Fable 5.1 usually obeys. Claude Fable 5.2 responds differently. In Anthropic's testing, such a line didn't stop it from thinking at `medium` effort or higher, and from `high` upward the model thinks ahead of almost every reply. The effort parameter, which controls thinking depth, is the setting to change: choose a lower level for the turns where easy requests take too long or cost too much.